**How to Produce a Brand Icon PNG for the Funding Digest Slide**

These steps follow Tier 1 of the logo pipeline in the funding-digest skill, which belongs to S&P Global's partner-built plugin in the anthropics/financial-services repository and builds a one-slide PowerPoint of recent funding rounds.

**1. Install the packages.** The skill describes `simple-icons` as bundling 3,300+ brand SVGs and working entirely offline, with no API keys or network calls. The `sharp` package converts SVG to PNG.

```bash
npm install simple-icons sharp
```

**2. Look up the company.** The `findSimpleIcon` function walks the package's exports, skips keys that do not start with `si`, and compares each `title` with the company name, ignoring case:

```javascript
const si = require('simple-icons');
for (const [key, val] of Object.entries(si)) {
    if (!key.startsWith('si') || !val || !val.title) continue;
    if (val.title.toLowerCase() === companyName.toLowerCase()) return val;
}
```

When that pass finds nothing, the function strips a trailing AI, Inc., Corp. or Ltd. and tries again. It returns `null` if neither attempt matches.

**3. Color and convert.** The `simpleIconToPng` function inserts the brand's official color from `icon.hex`, then resizes to 128×128 on a transparent background:

```javascript
async function simpleIconToPng(icon, outputPath) {
    const coloredSvg = icon.svg.replace('<svg', `<svg fill="#${icon.hex}"`);
    await sharp(Buffer.from(coloredSvg))
        .resize(128, 128, { fit: 'contain', background: { r: 255, g: 255, b: 255, alpha: 0 } })
        .png()
        .toFile(outputPath);
}
```

**4. Save and place the file.** The skill's guidelines put every logo at `/home/claude/logos/[company-name].png` as a 128×128 PNG with a transparent background. On the slide, logos appear 0.35"–0.5" tall, serving as accents rather than focal points, and logo styles should never be mixed randomly.